**How do I display Claude Fable 5.2's progress notes in my UI, with or without its reasoning?**

Set `thinking.display`, which governs what text comes back in `thinking` blocks, the blocks that carry the model's progress updates between tool calls. The default, `"omitted"`, leaves them empty. You have two useful values:

* `display: "updates"` returns a short summary of each progress update. It is in beta and needs the `thinking-display-updates-2026-08-18` header.
* `display: "summarized"` returns the updates together with summarized reasoning.

After changing the setting, update your rendering code so that it shows the non-empty `thinking` blocks appearing between tool calls. A client that still draws only `text` blocks will miss them.